A site reliability engineer is told that one issuer entry in her Claude API organization's federated identity setup needs a change. She has its ID. She wants to look at the entry first and then edit it, and she is unsure which HTTP method performs the edit.

In the Claude API's Federation endpoints, which manage workload identity federation (WIF), a single federation issuer has one path for both jobs:

```
GET  /v1/organizations/federation_issuers/{federation_issuer_id}
POST /v1/organizations/federation_issuers/{federation_issuer_id}
```

Get Federation Issuer uses `GET`, and Update Federation Issuer uses `POST` on the identical path. She puts her ID in place of `{federation_issuer_id}` in each. Reading and updating both require an OAuth access token with the `org:admin` scope, available from `ant auth login --scope org:admin` or a workload identity federation rule. Admin API keys are not accepted.